**Three Tickets, Three Specialists, One Unused Route**

An "invalid password" error at login was handled by the account specialist. A $49.99 charge where the customer expected $29.99 was handled by billing. A request for steps to bulk export project data to Excel was handled by technical. No ticket was assigned to the product specialist, although that route was defined alongside the others. These were the outcomes shown for routing, the pattern of selecting a specialized prompt based on the input's content, in the customer support demonstration of the Claude Cookbook's "Basic workflows" notebook, published on December 19, 2024.